**Q: As someone who maintains MCP tools, what was I expected to do to move to the standard name format?**

SEP-986, the Model Context Protocol (MCP) proposal created on 2025-07-16 that specified a tool name format, addresses tool authors directly: they SHOULD update both their documentation and their code to use the new format. Renaming in code alone leaves the docs out of step, so the recommendation covers both. The proposal also says a migration guide SHOULD be provided to help implementers update their tool names. Alongside that, non-conforming names SHOULD remain as aliases with a deprecation warning for at least one major version. SEP-986 is a Final, historical record, and the current MCP specification and changelog carry the authoritative requirements.